Two small irritations bothered Hana, a graduate student who works on a climate model kept in a large git repository. She kept switching thinking on or off by accident when her finger hit Tab, and the list of file names that appears after typing @ was slow to show up.

Both were addressed in version 2.0.72 of Claude Code, Anthropic's agentic coding tool for the terminal. The release moved the thinking toggle from Tab to Alt+T, specifically to avoid accidental triggers. After that change, Hana presses Alt+T when she wants to flip thinking.

File suggestions for @ mentions, the way a user points to a file in a prompt, became about 3× faster in git repositories. That figure is approximate and is stated for git repositories, which describes Hana's project. The release also improved file suggestion performance in repos with `.ignore` or `.rgignore` files.